Several private Model Context Protocol (MCP) servers can sit behind a Claude Enterprise MCP tunnel, so each incoming request has to be sent to the right one. The hostname settles it. Every server gets a route, with a name of your choosing and a target that is the server's internal HTTP or HTTPS URL. The name shows up as a subdomain of the tunnel domain, as `docs` does in `docs.abc123.tunnel.anthropic.com`. The component that compares a request's hostname with the routes is the proxy, `mcp-proxy`.